**Keeping a cached MCP discovery response to one authorization context**

Suppose two requests reach a Model Context Protocol (MCP) server with different access tokens. For some `server/discover` answers, version 2026-07-28 says each token needs its own cache, since sharing a cache between authorization contexts is forbidden (MUST NOT). Caching is still allowed, but a stored copy MAY be reused only inside the authorization context it came from. This rule applies when the `DiscoverResult` has its `cacheScope` field set to `"private"`.